# Runbook: a non-interactive Claude Code job fails on `apiKeyHelper`

**Scope.** This runbook covers `claude -p` jobs that authenticate through `apiKeyHelper`, the Claude Code setting that names a command which prints an API key. The job ends with:

```text
Your apiKeyHelper script is failing · This usually means you need to re-authenticate with your provider · Run /status to see the script's error output
```

**What already happened.** Claude Code re-ran the script and retried the request up to two more times before reporting the error, so at most three attempts were made. On versions before v2.1.208, expect a generic `401` authentication error instead, reported only after the whole retry budget was spent resending a placeholder credential.

**Steps.**

1. Search the job's stderr for `apiKeyHelper failed:`. In non-interactive mode, Claude Code writes the specific reason after that prefix.
2. Run the configured command directly in a shell to reproduce the failure.
3. If the command reports an expired session, sign in again with the credential provider, for example your SSO or secrets vault.
4. Check the output against the requirements. Stdout must contain the key and nothing else, as one token of printable ASCII up to 16,384 characters, and the exit code must be 0.
5. In an interactive session on v2.1.274 or later, run `/status`. An `apiKeyHelper` row marked `Failing` shows details such as the exit code and error output, and it goes away once a run succeeds.

**Skip `/login`.** While the `apiKeyHelper` setting is present, the helper's output outranks a saved login, so signing in leaves the failure in place.